**Net loss on a short run, no change on a long one**

One cost lever on Claude Platform produced no savings in the two runs Anthropic measured. On a short run the added cost outweighed what was saved, and on a long run nothing changed. That lever is context editing, a form of token hygiene. Developers considering it as a way to cut spend should test it on their own tasks, since these internal findings are directional only.